**What does "Usage limit reached" mean on my Home Screen widget?**

*I'm new to this. Claude made me an iPhone widget that asks it for a fresh writing prompt, and today it only shows that message.*

That message means you've gone past your plan's usage limit and have no usage credits to draw on. Each answer that a custom Claude for iOS widget gets from Claude counts toward your plan's limits. Past the limit, answers use usage credits if they're on; without credits, a widget that asks Claude says "Usage limit reached."

It's different from "Daily limit reached," which can appear after one widget asks Claude 30 times in a day on one device. Custom widgets are in beta on Pro, Max, and Ultra.